`model`, when overridden through `agent_with_overrides` in Claude Managed Agents (beta), replaces the agent's whole `model` object for that session, so two settings stored there are not carried over. Lacking `effort`, the session runs at the default effort level of the overriding model. Lacking `inference_geo`, the agent's geography pin is cleared and the workspace's `default_inference_geo` applies. To hold on to either setting, restate it in the override. This value contains neither field:

```python
"model": {"id": "claude-sonnet-5-6"}
```